Watching storage costs, Jonas wants each workspace disk to disappear with its sandbox, and he would rather not write a cleanup script after the coming GKE upgrade.

A Claude Managed Agents sandbox owns objects such as its volume and Secret, which point back to it through an owner reference that names an API version. Step 3 of the `cma-sandboxes` migration to the `v1beta1` Agent Sandbox API updates those references on PVCs, Secrets, pods and Services:

```sh
for object in $(kubectl -n cma get pvc,secrets,pods,services -o jsonpath='{range .items[?(@.metadata.ownerReferences[0].apiVersion=="agents.x-k8s.io/v1alpha1")]}{.kind}/{.metadata.name} {end}'); do
  kubectl -n cma patch "$object" --type=json -p '[{"op":"replace","path":"/metadata/ownerReferences/0/apiVersion","value":"agents.x-k8s.io/v1beta1"}]'
done
```

Without this step, once `v1alpha1` is gone (GKE 1.37.2-gke.1325000 removes it), Kubernetes leaves a volume or a Secret behind when it deletes the sandbox. Jonas can spot leftover volumes by comparing `kubectl -n cma get pvc` with `kubectl -n cma get sandboxes`.